Question first, rules second, scenarios third: a message to a Claude persona can be ordered this way. The question sits inside `<user_query>` tags. The line "Your rules for interaction are:" starts the next list, and "As AcmeBot, you should handle situations along these guidelines:" starts the final one. That sequence makes up the user turn of the AcmeBot example, Anthropic's illustration of role prompting for an enterprise chatbot.